`const` and `title` are the two properties of each option in the titled enum schemas for Model Context Protocol (MCP) elicitation, version 2026-07-28: `TitledSingleSelectEnumSchema` and `TitledMultiSelectEnumSchema`. `const` is the enum value, and `title` is the display label for that option. MCP's examples fill `default` with the `const` value, not the title, as this single-select field shows:

```json
{
  "type": "string",
  "oneOf": [
    { "const": "#FF0000", "title": "Red" },
    { "const": "#00FF00", "title": "Green" }
  ],
  "default": "#FF0000"
}
```